Alternative combinations are how a measured latency search on a Claude API workload handles changes that cannot run together. A combination is a set of changes switched on at once and measured on the eval. When two changes are incompatible, each is placed in a combination of its own, and no combination holds both. Message threads, which stop the conversation from being re-sent, are one example: the changes that a message thread excludes are tested apart from it.